**Q: After skill-creator grades a run, where does the result land, and what will I find in it?**

The grader agent in Anthropic's skill-creator plugin (`anthropics/claude-plugins-official`) writes its output to `<run-dir>/grading.json`, where `<run-dir>` stands for the run's directory. The file has seven top-level fields:

- `expectations`: graded expectations with evidence.
- `summary`: aggregate pass/fail counts.
- `execution_metrics`: tool usage and output size, taken from the executor's `metrics.json`.
- `timing`: wall clock timing, taken from `timing.json`.
- `claims`: claims extracted from the output and verified.
- `user_notes_summary`: issues flagged by the executor.
- `eval_feedback`: improvement suggestions for the evals.

Only `eval_feedback` is marked optional. It appears when the grader identifies issues worth raising.